Where the label appears, and whether the agent is already named, point a partner toward the right wording for Claude. An agent with an existing name can be presented as "{YourAgentName} Powered by Claude". Inside a menu already labeled "Agents", the bare word "Claude" is acceptable. In a dropdown menu, the preferred text is "Claude Agent". These three forms make up the allowed references in the branding guidelines that apply to partners integrating Claude Managed Agents, which is in beta.